An office manager tidying a SharePoint site asks Claude to move last year's project folder into an archive location. The folder holds several labeled Word documents that Claude was unable to open earlier that day, so he expects the move to be refused.

Label blocking won't refuse it on account of those documents. In Claude Desktop, the local Microsoft 365 connector compares a file's Microsoft Purview sensitivity label with the administrator's `sensitivityLabels` list before giving the file to Claude or changing it, starting with version 2.37337.1. When Claude moves, copies, or deletes a folder, however, the files inside the folder aren't checked.

That applies equally to a deletion: labeled files inside a folder don't make the list block it. An administrator who needs those files to stay in place should rely on the organization's own access controls.